**What the Stripe plugin for Claude recommends and warns against**

The Stripe plugin for Claude takes a position on how to build payments. Its marketplace listing on claude.com says that it steers developers toward two options, Stripe-hosted checkout and the Payment Element. The same listing says that it warns against legacy patterns, and it gives the Charges API as an example of one.